**Q: I'd like to expose more detail about an error in the `anthropic` Rust crate. Can I surface it through the `Other` arm, or split the existing variant in two?**

Neither is allowed under the CLAUDE.md of anthropics/anthropic-sdk-rust. `Unknown` and `Other` are the arms that match what has no name of its own. A value, variant or error code that gains a name silently stops matching them, so the rule is that nothing may be readable only through that arm.

Splitting is ruled out separately: an existing kind or variant is never split. New information about an error goes in one of two places, a new method or a new field of its variant.